**I'm new to managing Claude Desktop on 3P. Is there any record of how an EDR sensor's install went inside Claude's virtual machine?**

Yes, EDR install events cover this. EDR stands for endpoint detection and response. In Claude Desktop on third-party (3P), these events contain what Claude's virtual machine reports about an EDR sensor's install.

You receive them through the OpenTelemetry export, the feature that sends session activity to a collector that your organization runs. Since the export is off until you set it up, that setup comes first. It doesn't depend on the telemetry that the app sends to Anthropic. EDR install events sit alongside the export's other parts: content capture, user attribution, traces (beta), and tags (beta).